**Q: When we use "Move everything" to go from standalone Claude Design to Claude, does whoever clicks the button become the owner of all the projects?**

No. A project stays with its owner as long as that person is still a member of your organization and their role includes Artifacts. If someone was removed by mistake, add them back with the same email before the move.

Ownership changes when the owner has left the organization. In that case the project usually goes to your organization's Primary Owner, and a design system whose owner has left passes to the Primary Owner as well. The move can't be undone, so sort out membership and roles first.